# How to control automatic model switching for Claude Opus 5.6, Opus 5.5, and Opus 5

Automatic model switching is what moves a flagged request to another model. It is enabled by default the first time you select Claude Opus 5.6, Opus 5.5, or Opus 5 in the Claude apps or Claude Code. On the Claude API it is not active by default, and customers must opt into and configure fallbacks.

**While switching is on**

When a safety classifier makes your request fall back, Claude re-runs it on a less capable model in the same conversation. For a switch in your main conversation, a notice appears and the response carries the label of the model that answered. The model picker then remains on the less capable model for the rest of the conversation.

**To return to your original model**

1. Edit your previous message first, which often helps. If the original request is still in the conversation, the same safeguards may cause another fallback.
2. Choose Opus 5.6, Opus 5.5, or Opus 5 in the model picker. You can do this anytime.

**To turn switching off**

1. Open **Settings > Capabilities** in Claude, or **Config > MODEL & OUTPUT** in Claude Code.
2. Toggle **Switch models when a message is flagged** off. You can turn it off anytime.

**While switching is off**

A request that would fall back pauses the conversation, and no model change happens. You then choose between editing the message and retrying on Opus 5.6, Opus 5.5, or Opus 5, or manually sending the same message to a less capable model.